A museum's exhibit-label tool posts a question to its agent, starts listening afterwards, and sometimes misses the answer.

The order is the problem. A Claude Managed Agents session's event stream carries only events that happen after it opens, so it must be open before the message goes out. With the Python SDK's beta API, pointed at a self-hosted server and an idle session:

```python
import os

from anthropic import Anthropic

client = Anthropic()
session_id = os.environ["SESSION_ID"]

with client.beta.sessions.events.stream(session_id) as stream:
    client.beta.sessions.events.send(
        session_id,
        events=[
            {
                "type": "user.message",
                "content": [{"type": "text", "text": "Draft a label for the vase."}],
            },
        ],
    )

    for event in stream:
        match event.type:
            case "agent.message":
                for block in event.content:
                    if block.type == "text":
                        print(block.text, end="")
            case "session.status_idle":
                if event.stop_reason.type != "requires_action":
                    break
            case "session.status_terminated":
                break
```

The `send` call sits inside the `with` block. The reply arrives in `agent.message` events, whose text blocks the loop prints.